An accepted risk can sit out of view in the Compliance API's Security posture response: your store has an `accepted_risk` attestation, but the control reads `passed`, `matches_profile`, or `exceeds_baseline` and `attestation` is `null`. If the attestation later appears with the `status` `failed_check_accepted_risk`, the risk is in effect, and the daily check raises a single review flag. That appearance also resolves the stand-in record kept for the control in the meantime, the row 9 placeholder, which takes its name from the check's decision-table row.